**Q: I'm making a project assistant. How can it know on Monday what the team decided with it last week?**

Give it the memory tool, which persists state across conversations on the Claude API. It's meant for any agent that has to remember prior sessions. A project assistant tracking last week's decisions is one typical case, and a support agent recalling a customer's earlier issues is another. The declaration uses type `memory_20250818` and name `memory`:

```json
{
  "tools": [{ "type": "memory_20250818", "name": "memory" }]
}
```

If the assistant uses other tools for its work, list them in that same `tools` array alongside `memory`. Those tools do the work, and memory carries facts from one conversation to the next.